**Claude Platform on AWS**

Claude Platform on AWS is one of Anthropic's Claude API options for AWS customers. It gives access to the full Claude Platform while using AWS-native authentication and billing, and Anthropic also lists "dual commitment retirement" among its terms. Anthropic says the offering delivers the native Claude experience, with the full suite of Claude models and capabilities available on AWS.